Mei-Lin looks after software for a university research group. A lecturer has asked to add a chart-making plugin to Claude, and she wants to write down exactly which operations it offers before replying.

The plugin is the Flourish Connector, which according to its Claude marketplace listing creates interactive, editable charts in a user's Flourish account. The listing names ten tools:

```
flourish_list_templates
flourish_list_visualisations
flourish_get_template_details
flourish_get_visualisation_data
flourish_get_visualisation_settings
flourish_create_visualisation
flourish_duplicate_visualisation
flourish_update_visualisation_data_bindings
flourish_update_visualisation_data
flourish_update_visualisation_settings
```

Every name starts with `flourish_`, followed by a verb: two use list, three use get, one uses create, one uses duplicate and three use update. The tool names spell the word "visualisation" with an s, which matters if Mei-Lin copies them into her notes.